**Q: No OpenTelemetry data arrives from our cloud Cowork sessions. Misconfigured collector? Claude Enterprise, CMEK enabled.**

CMEK accounts for this without any collector fault. When a Claude Enterprise organization uses customer-managed encryption keys (CMEK), OpenTelemetry export from Cowork sessions in the cloud is off.

The scope is wider in the unified Claude experience, which brings chat and Cowork together. There, the disabled export includes cloud runs of scheduled tasks, and it includes the part of a chat that runs in the cloud. Expect no OpenTelemetry export from either one.